**Restricting an agent to your own MCP tools**

To give Claude nothing except your MCP tools in the Claude Agent SDK, take away every built-in tool, including ones like `Read`, `Grep` and `Bash`. An empty `tools` array does this in one line. The TypeScript options below register `weatherServer`, a server created with `createSdkMcpServer()`, strip out the built-ins with `tools: []`, and pre-approve one custom tool with `allowedTools`.

```typescript
options: {
  mcpServers: { weather: weatherServer },
  tools: [],
  allowedTools: ["mcp__weather__get_temperature"]
}
```